# On-Call Runbook: Successful Responses That Still Need Handling on Claude Opus 5.6

Use this runbook for an agent recently moved from Claude Opus 5.5 when the Claude API reports no error but the service misbehaves.

**Alert: streams closed by the client's idle timer.** With `display: "summarized"`, Claude Opus 5.6 sends each thinking summary after the reasoning ends, whereas Claude Opus 5.5 streams it during the reasoning. The remainder of the response streams as before. While the model thinks, an empty `thinking_delta` event arrives about once a second. Make the timer reset on every event, and show progress during the wait.

**Alert: JSON parsing failures.** Log the stop reason. In rare cases a structured outputs or strict tool use response doesn't match the schema, and Claude Opus 5.6 marks it `schema_enforcement_failed`, a value that Claude Opus 5.5 doesn't return. On Amazon Bedrock the mismatch arrives as an error. Handle the failure before any parsing or strict tool call.

**Alert: short or absent compaction summary.** Compaction is in beta, and Claude Opus 5.6 writes longer summaries for it than Claude Opus 5.5. A low `max_tokens` can cut one off or leave it missing. Raise the value to leave room.

**Alert: the agent lacks earlier tool results.** Context editing, also in beta, can clear old tool results. Claude Opus 5.5 receives a warning beforehand and Claude Opus 5.6 doesn't. Confirm that the agent saves what it needs in time.

**Alert: tool calls mishandled.** Claude Opus 5.6 puts server and client tool calls in one response more often than Claude Opus 5.5. If the agent uses both kinds, inspect the tool loop with such a response.